# Checklist for operating a private registry that serves Claude Code plugin archives

If your registry hosts zip files for `archive` plugin entries, clients authenticate with `headers` or with a `headersHelper` command that prints headers as JSON (Claude Code v2.1.238 or later). Check your server's behavior against the items below.

1. **Serve authenticated downloads from the archive URL's own origin.** If you redirect to a different scheme, host, or port, such as a separate storage host, the follow-up request arrives without any `headers` values or helper output. This holds for headers from the plugin entry and for headers from the marketplace `url` source.

2. **Authenticate on a name that survives filtering.** For each `marketplace.json` entry, Claude Code strips names used for request routing or client identity, among them `Host`, `Cookie`, and `X-Forwarded-*`. `Authorization` and similar authentication names pass through. The filter covers both the static `headers` and what the command prints.

3. **Expect refusals when you edit an entry during an install.** When Claude Code asks a user to accept an entry's command, the acceptance covers exactly the command and archive URL displayed. If either differs afterward, Claude Code refuses the install or update.

4. **Be careful with rotating query strings.** A change in the query string alone usually passes, with two exceptions: the VS Code extension and runs that use `--accept-command`.

5. **Tell automation owners which flag to use.** In a non-interactive shell, `--yes` on `claude plugin install` or `claude plugin update` accepts the command. To limit acceptance to the command that an earlier `--json` run displayed, they pass `--accept-command` with the `sha256` reported by that run.